The initiating-coverage skill, published in Anthropic's anthropics/financial-services repository, verifies the model and the valuation before Task 5 (Report Assembly) starts. For Task 2, it checks that the financial model exists and can be opened, has projections for 5 years, and contains Bull/Base/Bear scenarios. For Task 3, it checks that the valuation analysis is complete, a price target has been determined, a BUY/HOLD/SELL recommendation is set, and the DCF (discounted cash flow) and comps (comparable companies) work is done.